**Q: How is the WCAG checklist in the Design plugin's accessibility-review skill organized?**

Under four headings. The skill, which belongs to the Design plugin in Anthropic's knowledge-work-plugins repository, carries a "WCAG 2.1 AA Quick Reference" that sorts its numbered criteria into Perceivable, Operable, Understandable and Robust. Contrast and alt text criteria sit under Perceivable, keyboard and focus criteria under Operable, error identification and input labels under Understandable, and the requirement for a name, role and value on UI components under Robust. The audit report that the skill's template produces reuses the same four headings, with one findings table for each.